**Finding MCP Inspector credentials on a desktop machine**

On a typical desktop, the tokens and client secrets saved by the MCP Inspector persist across restarts and sit in the operating system's own credential storage. Look in Keychain on a Mac, in Credential Manager on a Windows PC, or in the libsecret Secret Service on Linux, where GNOME Keyring and KWallet are examples. This applies when the Inspector's probe manages to reach the OS keychain, as it does for most desktop installs. The service name to search for is `mcp-inspector`.